**Compiled ruleset (Claude Cookbook content moderation pipeline)**

A compiled ruleset is what Claude produces when it turns a written policy into machine-checkable form in the Claude Cookbook guide "Content policy enforcement with Claude". It is a single JSON document with three top-level keys. `derived_fields` holds the LLM-judged booleans that the compiler needed, `rules` holds the rules that the engine applies, and `uncompilable` holds clauses that map to no field and no judgment.

```json
{
  "derived_fields": {},
  "rules": [],
  "uncompilable": []
}
```